**Q: I'm a 1L and honestly the shape of the exam scares me more than the topics. Does Anthropic's exam-forecast skill say anything about what kinds of questions to expect?**

It does. The forecast template of the exam-forecast skill, in the law-student plugin of the claude-for-legal repository, has a part called "Question-style forecast" with three items. The first is the likely format, written as some number of issue-spotters, short answers and policy questions, or a similar mix. The second is fact-pattern density, rated fact-heavy, sparse or mixed. The third is call style, meaning how the question is posed: one broad call, multiple specific calls, or bullet sub-parts. The skill frames the forecast as a weighting heuristic for study time, not a prediction.